The Google Calendar connector lets Claude add, change, or delete events, and each of those actions can have a side effect for other people: Google Calendar can email the event's guests. If you don't want guests to receive that email, tell Claude not to notify them. For example, when asking Claude to move a budget review to a different time, add that the guests shouldn't be notified.